**Q: My notes on Claude Code list AgentOutputTool and BashOutputTool as two separate tools. Are those notes out of date?**

They are, for any version from 2.0.64 onward. Claude Code 2.0.64, released December 10, 2025, removed both AgentOutputTool and BashOutputTool in favor of a single new unified tool named TaskOutputTool. Your notes describe the setup from before that release.

The change shipped in the same version that let agents and bash commands run asynchronously and send messages to wake up the main agent. Record December 10, 2025 as the date when TaskOutputTool took the place of the two older tools.